On a self-hosted Claude Managed Agents server, tell the agent what to accomplish by putting the task description in a `user.message` event. This stands in for session outcomes, which the server rejects with a `400` error when you try to define one. A second cleanup applies to clients moved from the hosted service: delete any calls to Dreams, which get a `404` response from a self-hosted server.